**What a branded document must leave out**

Comic Sans, Papyrus and decorative fonts are banned outright, as are rainbow colors, gradients and any competitor branding or references. Two other bans have conditions attached: clip art and stock photos are barred when they lack approval, and animations and transitions are barred unless specified. These five prohibitions appear in `applying-brand-guidelines`, the brand example skill in Anthropic's claude-cookbooks repository.